**Q: Did the Claude Code update that brought in Opus 5.6 change anything about data retention? And can I just keep the old Opus?**

It did. Claude Code 2.1.354 changed the default Opus to a model that requires data retention. The exception is an organization confirmed for zero data retention with that model.

You can keep the earlier model. The Claude Code changelog says that to stay on Opus 5.5 you set `ANTHROPIC_DEFAULT_OPUS_MODEL`. Opus 5.5's model ID is `claude-opus-5-5`, while Opus 5.6, which the same release made the default Opus on most plans and providers, is `claude-opus-5-6`.